Five expert-written test cases, together with an agreed schema for test inputs and expected answers, are what Anthropic suggests asking for in the first week of an enterprise agent project. Four parties usually own the work: the business sponsor, experts, data governance and system owners. It can be held up when experts are not available or when data access is awaiting sign-off. In "Don't let infrastructure slow down your agent build," this request is named "test case schema and data intake."